**Q: `message._additionalProperties()` stopped compiling on Claude's Java SDK v3. Removed?**

Moved. Java SDK v3 makes `MessageParam` a union of `UserMessageParam`, `AssistantMessageParam` and `SystemMessageParam`, and three methods went from the union to those per-role classes: `_role()`, `_content()` and `_additionalProperties()`. Get the class that matches the message's role with `asUser()`, `asAssistant()` or `asSystem()`, then call the method on it:

```java
// Before (v2)
message._additionalProperties();

// After (v3), for a user message
message.asUser()._additionalProperties();
```

The methods without the underscore are still called on the message itself. `role()` is unchanged, and `content()` returns a `MessageContentParam`, or an `Optional<BetaMessageContentParam>` in beta.